**Terminology check for Claude Managed Agents: is "agent" the thing that's running, or is that the "session"? I keep mixing them up in design reviews.**

The session is the thing that runs. In Managed Agents, which is in beta, an **Agent** is a saved configuration holding five things: the model, the system prompt, tools, MCP servers and skills. It persists between runs.

A **Session** is one run that references that configuration. Traffic flows both ways during a session: it streams events back to you, and you send in user messages and tool results.

In a review, "we changed the agent" should mean that the stored configuration was edited, and "we started a session" should mean that a new run began using it.